**Q: I searched Enterprise applications in Entra for Anthropic's CMEK app and found nothing. What did I miss?**

Check two things. First, clear the default application-type filter under **Microsoft Entra ID > Enterprise applications**, then search for `anthropic-cmek-client-us`. Second, make sure the service principal was created. For Claude's customer-managed encryption key (CMEK) setup on Azure Key Vault, this command creates it in your Entra tenant:

```bash
az ad sp create --id 8635ae1a-3e5d-44e8-a4ed-e0f614466f87
```

Copy the `id` field from the output, which the Azure CLI role assignment uses. Should the command exit with an "already exists" error, retrieve the `id` this way:

```bash
az ad sp show --id 8635ae1a-3e5d-44e8-a4ed-e0f614466f87 --query id -o tsv
```